**Q: Is there a checklist for the `description` field when I define tools for the Claude API?**

There is, and it deserves care, because an extremely detailed description is the most important factor in tool performance. Cover four things:

1. What the tool does.
2. When it should be used, and when it shouldn't.
3. What every parameter means and how it changes the tool's behavior.
4. Important caveats or limitations.

A well-described `get_stock_price` tool shows the idea. Its text says the ticker must belong to a publicly traded company on a major US exchange like NYSE or NASDAQ, that the output is the latest trade price in USD, that it applies when someone asks for a specific stock's current or most recent price, and that it supplies no other information about the stock or company.